**Q: Where does the business-pulse skill in Anthropic's Small Business plugin get the calendar part of its report, and what ends up in it?**

That part of the report is called Commitments, and it comes from Google Calendar. The business-pulse skill, which lives in the GitHub repository anthropics/knowledge-work-plugins, has Claude call the `list_events` tool for two views. The first is filtered to the current week and surfaces the key items: meetings with customers, deadlines and important holds. The second looks forward over the next 7 days and highlights anything that involves external parties. Both views use the same `list_events` tool, with a different time window and emphasis for each.